Screenshots and viewport coordinates are only part of what Claude can use on a webpage. It can also work through the page's structure, which means the accessibility tree along with elements, forms, and tabs. Together these let Claude navigate, read, and interact with a site loaded in a browser under your application's control. The Claude Platform feature that combines the visual and structural approaches is the browser use tool.